A woman who runs a small landscaping company wants to see how many of her quote requests turn into signed jobs, but her customer system isn't connected to Claude. The growth-pulse skill in Anthropic's Small Business plugin, published in the GitHub repository anthropics/knowledge-work-plugins, treats HubSpot as its spine for the funnel, meaning the path from new lead to closed deal. Without HubSpot, funnel conversion is unavailable, and the pulse (the skill's growth brief) leans on revenue trend instead.

She still has a way to get the answer. The skill's fallback is a deal export from her CRM, the system that tracks her customers and deals, saved as a CSV file. That export gives the same funnel views, so she can export her deals, upload the file, and get funnel conversion from it.